An architect at a lab-results messaging vendor is sketching where employees' Claude traffic should run. Her diagram has boxes for Google's cloud and Amazon's, because the team already knows both, and she wants staff prompts covered by the safeguards that customers get. Her company signed a Business Associate Agreement (BAA) with Anthropic some time ago.

That agreement removes both boxes. With a BAA, Enterprise Frontier Safeguards (EFS, in beta) is not currently available on Claude Models on Google Cloud (Google managed), nor on Amazon Bedrock.

Claude Platform has its own condition: accepting the terms gives EFS access only to organizations that don't process protected health information (PHI), and a BAA doesn't change that. If her company also has Legacy Zero Data Retention (ZDR) alongside the BAA, it uses EFS in a new organization.